**Does the 10-minute wait start when I click save?** *I'm writing our launch checklist for a Claude Platform workspace on Enterprise Frontier Safeguards.*

No. The clock starts when the first new object appears under `slab/` or `safeguards-data/slab/` in the bucket selected under **Sealed Safety Data storage**, the setting that decides where Anthropic sends encrypted prompts, responses, and model reasoning. Send only test requests with no sensitive data until 10 minutes after that object arrives, then begin real traffic. Add a branch to your checklist for shared buckets: if another workspace already sends data to the same bucket, new objects aren't evidence of your change, so ask your Anthropic account team before sending real traffic. Enterprise Frontier Safeguards (EFS) is in beta.